Imagine an already compiled Java service that calls the Claude API and now has to run behind a proxy. With the Anthropic Java SDK, JVM configuration can cover this, since the client's default is to use JVM proxy settings such as `-Dhttps.proxyHost`. A team that prefers to state the proxy in its source builds a `java.net.Proxy` and gives it to the client builder:

```java
AnthropicClient client = AnthropicOkHttpClient.builder()
    .fromEnv()
    .proxy(new Proxy(Proxy.Type.HTTP, new InetSocketAddress("proxy.example.com", 8080)))
    .build();
```

The builder method that receives it is `proxy()`.